A 404 when asking for a Plugin's shares in a Claude Enterprise organization can mean that the organization, and not a member, owns the Plugin. Shares belong to member-owned Plugins, while organization-owned Plugins carry installation settings in their place. This is the defined behavior of the List Plugin Shares endpoint of the Plugins API in the Claude API, whose path is `/v1/organizations/plugins/{plugin_id}/shares` and whose method is `GET`.